One test attempt of a Claude blog-theme generator produced an unreadable color scheme, and all the developer can see is a low grade. Which model answered, what was said and what the page looked like all live in separate folders.

Three optional fields on a `RepResult`, the record of a single attempt in the hillclimb state schema v2, bring those details into `state.json` for the `report.html` renderer:

```ts
model?:      string,
attachment?: string,
transcript?: Turn[],
```

The adapter fills `model` with the id of the model that produced the attempt, taken from the response. It sets `attachment` to a relative path to that attempt's output screenshot. It puts the conversation in `transcript` as a list of `Turn` objects, each with a `role` and `content`. Any of the three can be left out, since the renderer hides what is absent.